An analyst at a logistics firm uses Claude Desktop on third-party (3P), the setup where her company configures its own inference provider. She keeps pasting the text of carrier announcements into the chat by hand, and she wonders whether the app could find such pages or open a link itself.

Claude Desktop includes a built-in tool for each job. Web Search runs a search-engine query and returns ranked results, which fits when she doesn't know where a page lives. Web Fetch retrieves the contents of a specific URL, which fits when she already has the link.

On 3P, both tools depend on her administrator's configuration. Whether search works depends on the inference provider that was configured. Fetch depends on the egress allowlist, the list of hosts the administrator permits, or on the company's own MCP server if Web Fetch is routed through one.